**Q: What will reviewers look at when I add a new option to a helper in anthropic-sdk-rust?**

The repository's CLAUDE.md sets six rules for options on helpers (hand-written public code built on the generated client):

- There is one way to do each thing, so don't duplicate an existing option or function.
- An option name can't change after release, so get it reviewed before the helper ships.
- If two settings can contradict each other, look for one setting with more values that removes that state.
- An on/off option accepts both values, so a caller can turn a client-level setting off for one request.
- The environment never overrides a value the caller set on purpose, unless the caller asks it to.
- If the option has a default, its doc comment says what the default is.